Before approving a pilot, an operations lead at a homeware store wants a plain list of everything the assistant can look up without changing anything. The merchant-mcp-server in Anthropic's anthropics/commerce-agents repository, which a hosted merchant agent calls, serves ten read tools. Six of them also record something. `get_business_snapshot` and `query_metrics` record the values that `present_metrics` resolves. `get_campaign_performance` records campaign provenance, `search_listings` records listing provenance, and `get_pending_changes` records change provenance; provenance is what the write tools later require. `get_listing` records provenance along with the full-record read that an edit needs. The remaining four are plain reads: `get_inventory_alerts`, `get_order_issues`, `get_pricing_context` and `recall_memories`.